**Q: What kind of key and permissions does the Claude Enterprise Plugins API need?**

It needs an Enterprise Admin API key that carries the right scope, which is a named permission on the key. Give the key `read:plugins`, `write:plugins`, or both, according to the HTTP methods it will call:

- `GET` endpoints accept `read:plugins`.
- `POST` and `DELETE` endpoints accept `write:plugins`.

For example, a script that only lists plugins with `GET /v1/organizations/plugins` works with `read:plugins`. A pipeline that uploads a version with `POST /v1/organizations/plugins/{plugin_id}/versions` needs `write:plugins`. Besides these, two other scopes also permit reads, so `read:plugins` is not the only route to read access.